# Briefing: How Four Zoom Video SDK Features Report Outcomes on Windows

The Zoom Video SDK for Windows tells an app about results through `IZoomVideoSDKDelegate`, its interface of callback methods. The signatures in the Zoom plugin's delegate methods reference show that features report outcomes in different shapes, so a developer should check the shape before writing a handler.

**Broadcast streaming passes a success flag.** Each response callback opens with `bool bSuccess`. The start response is `onStartBroadcastResponse(bool bSuccess, const zchar_t* channelID)`, the stop response is `onStopBroadcastResponse(bool bSuccess)`, and the get broadcast status response is `onGetBroadcastControlStatus(bool bSuccess, ZoomVideoSDKBroadcastControlStatus status)`.

**RTMS has a status callback and a failure callback.** RTMS stands for Real-Time Media Streams. A change in RTMS status calls `onRealTimeMediaStreamsStatus(RealTimeMediaStreamsStatus status)`. When RTMS fails, the SDK calls `onRealTimeMediaStreamsFail(RealTimeMediaStreamsFailReason failReason)`, which carries a reason.

**Canvas snapshots split by outcome.** A snapshot that is taken successfully leads to `onCanvasSnapshotTaken(IZoomVideoSDKUser* pUser, bool isShare)`. One that cannot be taken due to compatibility leads to `onCanvasSnapshotIncompatible(IZoomVideoSDKUser* pUser)`.

**Subsession help separates the request from the result.** Subsessions are breakout rooms. Receiving a help request from a subsession calls `onSubSessionUserHelpRequest(ISubSessionUserHelpRequestHandler* pHandler)`, and the help request result is delivered to `onSubSessionUserHelpRequestResult(ZoomVideoSDKUserHelpRequestResult eResult)`.

| Feature | Where the outcome appears |
|---|---|
| Broadcast streaming responses | The `bSuccess` parameter |
| RTMS | `status` for changes, `failReason` for failure |
| Canvas snapshot | The choice of callback that is called |
| Subsession help request | The `eResult` parameter |